Mei, who runs infrastructure for an online bookstore, is linking the company's gateway to Claude Tag when the dialog says: "The check can't run right now. Try again later, or skip the check and record why." Her instinct is to comb through the gateway's configuration for a mistake.

That search isn't needed. In Claude Tag's **Federated agent access** console, the connection check depends on test tokens that Anthropic produces, and this message means Anthropic couldn't produce them. The problem is on Anthropic's side, not her gateway's. Mei should wait a few minutes and click **Run check and connect** again. Rapid retries are a poor idea, since running the check too many times in quick succession triggers a limit shared by the organization's admins. If the message persists, the dialog offers a **Skip the check** option.